The `secret_name` field, holding an environment variable name such as `NOTION_API_KEY`, is the key of an `environment_variable` vault credential in Claude Managed Agents (beta). Inside the sandbox the variable contains only an opaque placeholder. At egress, when the agent sends an outbound request, the real secret replaces the placeholder, so the agent never sees the value. The type fits CLIs, SDKs and direct API calls, provided the client sends the secret verbatim. Self-hosted sandboxes do not yet support it.